When an application wants exactly one token back from Claude and nothing longer, a single value in the API request achieves it. The value is 1, and the parameter that takes it is `max_tokens`. The evaluation set of the Claude Cookbook RAG (retrieval augmented generation) guide from July 2, 2024 treats this as the correct method for limiting a response to one token, written as follows:

```json
"max_tokens": 1
```